Samir trimmed his Claude Code review helper down to a few read-and-search abilities. It still applies the one checklist he named for it, but it no longer picks up any of the team's other checklists in the repository.

The cause is his `tools` list. A Claude Code custom subagent preloads the skills named in its `skills` field, and it reaches other skills through the Skill tool, provided it has that tool. When a custom subagent is given a `tools` list, `Skill` should stay in it so the subagent can still invoke unlisted skills. Samir edits the frontmatter of his agent file in `.claude/agents`:

```yaml
tools: Glob, Grep, Read, Skill
skills: accessibility-audit
```

Now `accessibility-audit` loads in full at startup, and the subagent can find and invoke the others through the Skill tool.